Staying under the token budget is the stated reason for auditing, composing, and refactoring CLAUDE.md files with a particular skill available through the Claude marketplace. That skill is delivered as the single included component of a plugin. The plugin is listed as Claude Md Composer, and the skill inside it carries the identifier `claude-md-composer`.